A software developer who studies price charts as a hobby is tired of coding every momentum and trend formula by hand. She would rather have the standard calculations ready to query while she works with Claude.

The Alpha Vantage MCP Server in the Claude marketplace offers 50+ technical indicators, which are measures calculated from market data such as price and volume. Its listing names RSI, MACD, moving averages, Bollinger Bands and VWAP as examples. Indicators appear as individual tools, and the listed ones include:

```
AD, ADOSC, ADX, ADXR, APO, AROON, AROONOSC,
ATR, BBANDS, BOP, CCI, CMO
```

Since the server supplies these indicators directly, she can query them instead of writing the formulas herself. She adds it through the "Add to Claude" link on the Alpha Vantage marketplace page.